A backend developer at a fintech startup sees her gateway refuse tokens from the Claude Office add-in, although sign-in succeeds. Decoding one, she finds an issuer with no `/v2.0` and no `preferred_username` claim. These are the marks of a v1.0 access token, which most JWT middleware rejects by default.

The claude-for-msft-365-install plugin explains the cause. Her company's own Entra app uses *Expose an API*, and Entra issues v1.0 access tokens when the token version is left unset. The fix is one setting in the Entra app's *Manifest*:

```json
"accessTokenAcceptedVersion": 2
```

The step applies only if *Expose an API* was set up, as it is for gateway or bootstrap authentication (`entra_scope`, `gateway_auth_source=entra`). The keyless direct Foundry path has no *Expose an API* step and doesn't use this setting.